The Bitsight MCP server can read Bitsight data on a user's behalf and bring it into a Claude conversation. The data it pulls includes company ratings, findings, alerts, vendor portfolios, and threat intelligence. This reading capability is one of the key capabilities of the server, which is available through the Bitsight plugin in the Claude marketplace and connects Claude to the organization's Bitsight data.